Fetching a playlist from Zoom IQ is done with the Get a user's playlist API, which exists in a current version and a deprecated one. Two Zoom classic OAuth scopes list both versions and nothing else, and each is described as "View all playlists information". The Zoom plugin's `classic-scopes.md`, in the anthropics/knowledge-work-plugins repository, gives their names as `iq_playlist:read` and `iq_playlist:read:admin`.